Two types in the Claude API reference, `beta_managed_agents_session_refusal` and `beta_managed_agents_session_refusal_stop_details`, cover refusals for Claude Managed Agents sessions. Both are listed under `beta/sessions/events`. They relate to the `session.status_idle` event, which reports a turn that a safety classifier refused. Refusal fields for the Messages API are kept elsewhere in the reference, for example `refusal_stop_details.category` under `messages`.